A chess-coaching site calls the Claude API from three places: a GitHub Actions workflow that generates puzzle hints, a Google Cloud service that annotates games, and a back-office app registered in Okta. One shared key is pasted into all three, and the lead developer wants each to prove its own identity.

With Workload Identity Federation, each workload trades a signed JWT from its identity provider for a short-lived Anthropic token. The JWT comes from a different place in each case:

- The CI workflow on GitHub Actions presents the Actions OIDC token.
- The Google Cloud workload presents a Google-signed identity token from the metadata server.
- The Okta service application uses the client-credentials flow.

In the Claude Console's **Connect workload** wizard, GitHub Actions and Google Cloud have their own tiles, while Okta is set up through **Custom OIDC**.